# Tracking plugin releases: version labels versus version IDs

A pipeline that publishes through the Claude Enterprise Plugins API sees two kinds of version information on the plugin object, and only one identifies a build.

## The label

A plugin's manifest declares `name`, `displayName`, `description`, and `version`. The API returns the served version's declared `version` as `manifest_version`, after removing one leading `v` or `V`.

| Declared `version` | `manifest_version` |
| --- | --- |
| `"v1.4.0"` | `"1.4.0"` |
| `"latest"` | `null` (does not start with a digit) |
| More than 64 characters | `null` |
| Any character outside ASCII letters, digits, `.`, `+`, `-` | `null` |
| None declared, or not recorded | `null` |

No upload is refused on account of its `version`, and two versions can share a `manifest_version`. For a plugin synchronized from Git, the entry in `marketplace.json` (the file that lists the marketplace's plugins) sets `name` and can set the version, display name, and description, so the label may not match `plugin.json`.

## The IDs

`served_version_id` names the version members get, and `latest_version_id` names the newest one. Both begin with `pluginver_`. `served_version_pinned` stays `false` until the plugin is pinned and is `true` from then on. Setting the served version with `POST /v1/organizations/plugins/{plugin_id}` sets the pin.

## Steps for the pipeline

1. Record the `pluginver_` ID of each build, and treat `manifest_version` as display text.
2. Compare `served_version_id` with `latest_version_id` to see whether a newer version exists that is not served.
3. Treat `updated_at` as a hint. It moves when the served version changes, on pinning, and normally when a version is stored. A waiting version moves it once served, not necessarily when stored. Shares, installation settings, and scan-only changes never move it.